The remote session endpoints of the Compliance API return transcripts of remote sessions for Claude Enterprise. These include Cowork sessions started on claude.ai web or mobile and Claude Tag sessions started in Slack. Remote sessions run in the cloud in Anthropic-managed environments, and Claude Tag sessions can also run on a self-hosted runner pool. Sessions in the new projects experience are classed as remote no matter where they run.